Seven suffixes, namely add, change, count, find, find_steps, tags and views, are each joined to the prefix `person_` in one group of tools for Cloze Relationship Management. The resulting names are `person_add`, `person_change`, `person_count`, `person_find`, `person_find_steps`, `person_tags` and `person_views`. This group of seven is the set of person tools in the Cloze MCP Server, which appears in the Claude Marketplace under the title Cloze MCP.